**New to this. How do I tell which email domain got verified for our organization?**

Look for the `org_domain_verified` activity in the Claude Compliance API's activity feed, which you query with `GET /v1/compliance/activities`. Its response object, `OrgDomainVerified`, is recorded when an organization domain was verified. The `domain` field holds the email domain that was verified for the organization, for example "example.com".

```
GET /v1/compliance/activities?activity_types[]=org_domain_verified
```

Treat `domain` as something that might not be there: it is an optional field, and its value can be null. The earlier step, when verification was started, is logged separately as `org_domain_add_initiated`, and that activity has no `domain` field.